Sharing a certificate authority (CA) with an install on the wrong Claude Enterprise MCP tunnel means that CA must stay on that tunnel, because revoking it would fail the other install's requests immediately. With no such sharing, an Owner opens the wrong tunnel's page and revokes it. You learn which case applies by printing each install's **CA fingerprint** and checking whether another install there prints the same value as the install you corrected.